Every conversation with Claude starts out private, and that default always applies. A person who wants to show one to someone else, such as a friend who asked how a recipe was adapted, can produce a snapshot of the conversation that opens through a direct link. The feature that does this is chat sharing, started from the chat's "Share" button. Public sharing isn't available to Team and Enterprise users, whose default audience is their own organization unless an admin lets them invite specific outside people.